**New agent version published, yet references stayed behind**

Publishing a new version of a Claude Managed Agents agent through Terraform leaves some references on the earlier one. A deployment (`anthropic_beta_deployment`) can keep the version it has. A delegation entry in `predefined_agents` can do the same, catching up only if it shifts position, say because you inserted or deleted an entry above it; its only other moment of taking the latest version was its first apply. In the Anthropic Terraform provider, this is the behavior of references that omit `version`.